Qodo is a plugin listed in the Claude plugin marketplace on claude.com. It brings three things from Qodo into a coding agent: codebase intelligence, coding standards, and code review. The plugin's listing says that it brings shift-left code review directly into the Claude Code workflow. "Shift-left" refers to moving review toward the earlier stages of development.